# Troubleshooting: a managed MCP server is missing or won't connect

**Applies to:** Claude Desktop on 3P, where an administrator has deployed an MCP server to users' devices as a managed connector.

**Symptom:** The configuration is saved or deployed, but the server isn't where you expected it in Claude Desktop, or it doesn't connect.

**Look on the Plugins page.** A remote server that has never connected, for instance because it needs a sign-in, can be listed on the **Plugins** page under **From your organization**. When it isn't in that list, open **Plugins > Your plugins > Show all**.

**Read the server's own response.** Click **Test this connection** in the in-app configuration window. You get either the list of the server's tools or the error that the server returns. After any save or deployment of the configuration, also confirm in Claude Desktop that the server connects.

**Check authentication.** If the server requires authentication, its entry has to use one of three methods: OAuth sign-in, a headers helper (an executable that prints request headers), or a TLS client certificate.

**Check reachability.** Public and internal servers are both supported, provided that users' devices can reach them over HTTPS.

**Check the directory label.** If the connector came from the Claude connector directory at claude.com/connectors, see whether it is labeled "Made by Anthropic". Connectors with that label are hosted on Anthropic infrastructure, and other than Microsoft 365 they work only in standard Claude Desktop. Directory connectors without the label can be deployed to Claude Desktop on 3P.